An alumni association has inherited five small apps, written in Python, TypeScript, Ruby, PHP and C#, and each drafts event invitations with Claude. The lone maintainer wants two pieces of code to wrap every request in all five and needs a cheat sheet.

Anthropic SDK middleware fits, since it runs your code before each request is sent and after each response arrives. These five SDKs all take several middleware as a list at client creation:

| SDK | Registration |
|---|---|
| Python | `middleware=[first, second]` |
| TypeScript | `middleware: [first, second]` |
| Ruby | `middleware: [first, second]` |
| PHP | `'middleware' => [$first, $second]` |
| C# | `Handlers = [first, second]` |

TypeScript and Ruby are written identically. PHP quotes the key, and C# is the one with a different name, `Handlers`. The order of the list is the order in which the middleware runs.